**Agency location details in a law enforcement request to Anthropic**

The location details in a law enforcement request tell Anthropic where the requesting agency is based. Anthropic asks for five items:

- the law enforcement agency's country
- the city
- the state or province
- the zip or postal code
- the law enforcement address

An agent who is authorized to gather evidence in connection with an official investigation should put these in the email that requests records, together with the agency's name and the contact person's details.